A municipal transit help line runs a chat agent that reaches a timetable service through the MCP connector. The timetable team notices their server being asked for its tool list again and again within one conversation. The agent's history builder, it turns out, rebuilds each past assistant turn from its text alone.

On the Claude API with the beta header `mcp-client-2026-09-15`, a response for which the API fetched a server's tool list opens with an `mcp_tool_listing` block per server fetched. When that assistant message is sent back exactly as it arrived, with those blocks in place, later requests reuse the list rather than asking the server again. The fix has two parts: store and replay the assistant message unchanged, and attach `mcp-client-2026-09-15` to every request whose history carries an `mcp_tool_listing` block, not just the request that produced it.